Path 2 of the Zoom Team Chat skill (`build-zoom-team-chat-app`, part of the Zoom plugin for Claude) is the quick start for the Chatbot API, used for interactive bots. Its five steps each link to a document: the API Selection Guide to confirm the Chatbot API is right, Environment Setup to get credentials including the Bot JID (an identifier for the bot), Webhook Architecture to understand webhook events, the Chatbot Setup Example to build a first bot, and the Message Cards Reference to create rich messages.